A media company uses a newsroom writing tool built on Claude Platform and holds its own Google Cloud Storage bucket. Its admin is granting reviewers access to folders directly beneath the organization ID, copying a path from general instructions, and the tool's developer notices that the path is one level short.

In a customer's own Cloud Storage bucket under Enterprise Frontier Safeguards (EFS, in beta), folders sit under `<organization ID>/<user profile ID>/`. Other EFS pages show `<organization ID>/`, which doesn't apply here. The longer prefix covers three things: the access that the customer grants reviewers, the `safeguards-data/slab/` folder, and the `review-responses/` folder, where Anthropic reads the customer's responses to Safety Cases. The media company's responses therefore go under `<organization ID>/<user profile ID>/review-responses/`. The vendor should tell the customer about this path when handing over the setup.